**Running a Claude Agent SDK agent as a local server on port 8000**

A chat-shaped agent needs a process that stays up and accepts follow-ups, which a one-off `docker run` cannot provide because each run starts a fresh session. The "Hosting your agent" cookbook (May 22, 2026) meets this need with its hybrid tier, 1b: the Python Claude Agent SDK research agent behind an unauthenticated HTTP server at `http://localhost:8000`. Docker Compose brings it up and builds an image named `research-agent` along the way:

```bash
cd hosting/docker && docker compose up --build -d
```